# Where Claude for M365 keeps its data

Claude for M365 runs inside a webview, the embedded browser that Office provides for add-ins. Like a web page, the add-in saves its state in that browser's storage, which sits on the user's own device. Four kinds of data live there:

- chat history
- skills that the user uploaded
- connector registrations
- sign-in credentials

Two browser mechanisms hold this data. One is a set of IndexedDB databases, such as `claude-chat-history` for conversations and `claude-local-skills` for uploaded skills. The other is local storage. Both are inside the operating system profile of the signed-in user.

Storing data on the device does not mean that the data never travels. Some of it still leaves the device while the add-in is in use.

## No backup and no sync

Anthropic keeps no backup of this on-device data, and nothing syncs from one device or browser to another. A user who works on a desktop and a laptop has two separate stores, so a conversation held on one machine is absent from the other. The single exception is a skill that the user saves to their Claude account.

## What this means for device lifecycle

The data lasts only as long as the device and profile that hold it. Rebuilding a machine, reimaging it, wiping the profile, or handing the machine to someone else loses the chat history, uploaded skills, connector registrations, and credentials. With no copy at Anthropic to restore from, an administrator who wants to keep the data has to export it before any of those operations begins.